`error.message` is the place in a Claude API `400` response that identifies a rejected beta value. Its text starts with "Unexpected value(s)" and continues with the refused name between backticks, then refers to the `anthropic-beta` header, which carries the names of experimental features. The request's identifier is stored elsewhere: `request_id`, whose value has the prefix `req_` (for example `req_011CcnGfC9fELffo2EALu4Wd`), is a top-level field of the body and not a member of the `error` object.